**My integer parser crashed on `"12050.5"` in a Claude API spend summary. How can there be half a cent? Also, one heavy user briefly showed zero.**

That value is `period_to_date_spend` in the `SpendSummary` object: the member's spend so far in the current period. It is a non-negative decimal string in the minor unit of `currency`, which is cents for USD. Metered usage is not rounded to whole cents, so the string may carry up to three decimal places. With USD, `"12050.5"` is 12,050.5 cents, or $120.505. Parse it as a decimal number.

As for the zero, the field reads `"0"` when the spend reading is temporarily unavailable. A `"0"` therefore doesn't prove that the member has spent nothing.